`allowUnixSockets` is the Anthropic Sandbox Runtime (srt) configuration that lets Unix sockets, used for local inter-process communication, through the sandbox. It can inadvertently grant access to powerful system services, and that access could lead to sandbox bypasses. Allowing `/var/run/docker.sock`, for instance, would effectively give the sandboxed process access to the host system through exploitation of the Docker socket. The srt README encourages users to consider carefully any Unix socket that they allow.